**Q: All we do is stamp the time into the system prompt and drop last turn's `<reminder>` block. Harmless housekeeping, surely?**

Both are edits on Claude API models with preserved thinking, such as Claude Fable 5.2 and Claude Sonnet 5.5, where each `thinking` block is tied to the `system` prompt, `tools` and messages that preceded it. A time rendered per request makes consecutive requests differ, and so does today's date in a tool description. `prefix_diff.py`, which compares captured requests pair by pair, reports them like this:

```text
system[0] changed at char 53: "... Be concise." -> "... Be concise. Current time: 2026-09-02T15:04:05Z."
messages[2] (user) content[1] (text) removed: {"text":"<reminder>Answer in one sentenc...
```

A dated tool description appears under that tool's name, for example `tools: lookup_order description changed`.